**Which events can ask me for permission in Claude Managed Agents, and when is the right moment to respond?**

There are three: `agent.tool_use`, `agent.mcp_tool_use`, and `agent.custom_tool_use`. A call needs your confirmation when its `evaluated_permission` value is `ask`.

Respond when that event arrives. In Claude Managed Agents (beta), an agent with workflow runs open, or a session with async tools, can leave a call waiting while the session stays `running`. Waiting for `session.status_idle` could then stall the call. Inside a Python stream loop, with `approved_by_user` as your own function:

```python
if event.type in ("agent.tool_use", "agent.mcp_tool_use", "agent.custom_tool_use"):
    if event.evaluated_permission == "ask":
        approved = approved_by_user(event.name, event.input)
        client.beta.sessions.events.send(
            session.id,
            events=[
                {
                    "type": "user.tool_confirmation",
                    "tool_use_id": event.id,
                    "result": "allow" if approved else "deny",
                },
            ],
        )
```

An allowed custom tool call still needs you to run the tool and send a `user.custom_tool_result`.